**Does the API drop thinking silently, or tell me?**

*I want a log of what Claude Opus 5.5 lost when we use `"drop_block"` on the Claude API. Is there any trace?*

There is. With `thinking.block_binding.prefix_mismatch_behavior` set to `"drop_block"` and the beta header `anthropic-beta: thinking-binding-controls-2026-08-01`, a request containing thinking blocks that fail the prefix check (the test that content before a block is unchanged) goes through. Its `input_transformations` array lists every block the API dropped.

Expect repeats in your log. Suppose blocks 1 and 2 predate your code's change. They're dropped on the first rescued request, which produces block 3. On the next request, 1 and 2 are dropped again, 3 is kept and 4 is new. Thinking created after the change stays from then on.